The Enterprise Frontier Safeguards (EFS) CloudFormation template from Anthropic, which creates a customer-held Amazon S3 bucket, opens its bucket policy with `NobodyHardDeletesSlabVersions`. The statement applies to every principal and blocks one action on two prefixes:

```yaml
- Sid: NobodyHardDeletesSlabVersions
  Effect: Deny
  Principal: "*"
  Action: s3:DeleteObjectVersion
  Resource:
    - Fn::Sub: "${RetentionBucket.Arn}/slab/*"
    - Fn::Sub: "${RetentionBucket.Arn}/safeguards-data/slab/*"
```

While the statement stands, no request can permanently remove a version in those folders. The bucket's lifecycle rules are unaffected and continue to remove versions. Emptying the bucket requires taking this statement out of the policy beforehand.